MedicationRequest is a FHIR R4 resource with four required elements: `status`, `intent`, `medication[x]` and `subject`. The resource examples reference of the `fhir-developer` skill in Anthropic's Claude for Healthcare plugin shows two ways to supply `medication[x]`. One is inline, as `medicationCodeableConcept`. The other is `medicationReference`, which points to a separate Medication resource:

```json
{
  "resourceType": "MedicationRequest",
  "status": "active",
  "intent": "order",
  "medicationReference": {"reference": "Medication/123"},
  "subject": {"reference": "Patient/456"}
}
```